A site reliability engineer pictures a bad Monday: the sign-in her agent uses to read error reports expired over the weekend, and nobody found out until a new bug went unfixed. In the Sentry autofix quickstart in anthropics/claude-quickstarts, that sign-in is an `mcp_oauth` credential for the Sentry MCP server, stored in a Claude Managed Agents vault and attached to each session. Its refresh fails if the grant was revoked or the Sentry session behind it lapsed. The quickstart suggests registering a webhook for `vault_credential.refresh_failed`, so that a failed refresh reaches a person before the next issue's session fails on it. The remedy for a failed refresh is to sign in again:

```bash
npm run sentry-login
```